**Questions and answers before adopting Claude Managed Agents tools**

*Is the feature generally available?*
No. The tools of Claude Managed Agents have beta status, and the beta header is `managed-agents-2026-04-01`.

*Which platforms offer it?*
It is available in beta on the Claude API, on Amazon Bedrock and on Claude Platform on AWS. On Amazon Bedrock the web fetch and web search tools are missing, though AWS's Web Search Tool, accessed through Amazon Bedrock AgentCore Gateway, can supply web search.

*Does it qualify for ZDR?*
Claude Managed Agents is not ZDR eligible. The only exception is self-hosted Managed Agents under Legacy ZDR.

*How long do session transcripts last?*
They persist until you delete them, since sessions are stateful resources.

*Who decides when a built-in tool runs?*
Within a session Claude uses the built-in tools autonomously. The developer's control lies in the agent configuration, where the `tools` array fixes which tools the agent has.

*What changes when a session has async tools?*
The agent's tool calls are issued from scripts, and the shell is not limited to one of them: several scripts can use it.

*What happens when a command prints an enormous result?*
Output beyond 100,000 characters, or about 25,000 tokens, is placed in a file in the sandbox. The model sees a cut-down preview and the file path, and can go to the file for the rest.